The Zoom plugin's contributing guide, `partner-built/zoom-plugin/CONTRIBUTING.md` in anthropics/knowledge-work-plugins, sends questions to two places. Questions about contributing go in a GitHub issue, and contributors are told to check existing issues before creating new ones. Zoom-specific questions, feedback and improvement requests for the agent skills go to the Zoom Developer Forum at devforum.zoom.us.